**Q: The Google Cloud Storage option for EFS says "Not available yet" in my Claude Console. Am I on the wrong screen?**

That label means you should contact your Anthropic account team. The same applies when the **Connect storage** button is missing or unavailable.

To confirm your route for Enterprise Frontier Safeguards (EFS, in beta) customer-owned storage: an Organization Admin opens the Data retention page at platform.claude.com/data-controls/retention, selects **Organization** at the top, and clicks **Connect storage**. Do this inside the Anthropic organization whose workspaces will use the bucket. On Claude Platform, the dialog asks for a provider, and you select **Google Cloud Storage**. On Claude Models on Google Cloud (Anthropic managed), there is no provider question, and the project number arrives filled in.